**Troubleshooting: Claude Haiku 5.5 writes more text than a notification card can hold**

*Symptom.* A delivery app calls Claude Haiku 5.5 (`claude-haiku-5-5`) through the Claude API to turn order updates into one-line notifications. The text that comes back reads like a friendly message from a person and overflows the card.

*Likely cause.* Current Claude models, Claude Haiku 5.5 among them, give engaging responses. That quality is a good match for products built around rich, human-like interaction, but a notification card wants only a few words.

*Fix.* Anthropic's advice for anyone who prefers shorter replies is prompt engineering, meaning that you write and revise the prompt so it steers the model toward the length you need. For this app, the prompt could say: "Write one sentence of no more than 15 words that states the order status. Leave out greetings."

*Checking the fix.* Open the Claude Console at platform.claude.com, where prompts can be drafted and tested directly in the browser. Paste in several real order updates, read the results, and adjust the wording until the replies fit the card.

*If the replies still run long.* Read Anthropic's Prompting best practices guide. It holds general prompting guidance as well as model-specific guidance, so check both kinds of advice against your prompt.

*Getting help.* Remaining questions can go to Anthropic's support team at support.claude.com or to the Discord community at anthropic.com/discord.